**Q: So my morning briefing task in Claude Code Desktop just didn't happen today. The history says it was skipped, but there's no explanation that I can see. How do I find out what went wrong?**

Hover over the skipped entry. In the history on a scheduled task's detail page, hovering a skipped run reveals the reason, which is one of these: your computer was asleep, the task's previous run was still in progress, or other scheduled tasks were already running. If sleep was the cause, remember that local tasks fire only while the desktop app is open and the computer is awake. The **Keep computer awake** setting prevents idle-sleep, although closing the laptop lid still puts the machine to sleep.